While testing a transcript parser, a data engineer named Farah finds a blank piece of text inside a user's message from a cloud-run Cowork session. She suspects that her code dropped something.

The blank can come from the Claude Compliance API itself. She fetched a remote session transcript (remote sessions are Cowork sessions in Anthropic-managed cloud environments) with:

```
GET /v1/compliance/apps/sessions/remote/{claude_remote_session_id}/messages
```

Claude's apps add notes for the assistant to a user's message without showing them to the user, and some of those notes are withheld from this transcript. A withheld note arrives as an empty `text` block carrying `added_as_context: true`. If Farah's blank block has that flag, it is a withheld note and her parser lost nothing. The withholding covers only some notes: other added text is returned in full.